Jonas ran one permission command for the Google Cloud key behind a Claude-based wine-list annotator and crossed "give Anthropic access" off his list. He is only half done.

For customer-managed encryption keys (CMEK), Anthropic's service account gets two roles on the Google Cloud KMS key, which takes one gcloud command per role:

```bash
gcloud kms keys add-iam-policy-binding <your-key-name> \
  --project=<your-project-id> \
  --location=<region> \
  --keyring=<your-keyring-name> \
  --member="serviceAccount:anthropic-cmek-client-us@gcp-anthropic-cmek-clients.iam.gserviceaccount.com" \
  --role=roles/cloudkms.cryptoKeyEncrypterDecrypter

gcloud kms keys add-iam-policy-binding <your-key-name> \
  --project=<your-project-id> \
  --location=<region> \
  --keyring=<your-keyring-name> \
  --member="serviceAccount:anthropic-cmek-client-us@gcp-anthropic-cmek-clients.iam.gserviceaccount.com" \
  --role=roles/cloudkms.viewer
```

In the Google Cloud console, both roles fit in one Grant access dialog: Jonas selects Cloud KMS CryptoKey Encrypter/Decrypter, clicks **Add another role**, selects Cloud KMS Viewer, and saves. Before saving, he must check that **Resource** shows the key itself, not the key ring or the project.